A data engineer who has just inherited an unfamiliar repository needs three different things this week: a quick search for where a table is written, a researched strategy for a migration, and a long job with many steps. He asks whether he must define his own helpers first.

Claude Code already includes several built-in types of subagent, the self-contained agents that work in their own context windows and return only relevant results. Anthropic's guide lists three among them. Explore agents are optimized for fast, read-only code search, which matches his hunt for the table write. Plan agents research codebases before presenting implementation strategies, which matches the migration. General-purpose agents handle complex multi-step tasks, which matches the long job. Claude Code often spawns subagents on its own, and he can also ask for one directly in conversation.